**`/mnt/memory` for your own workers**

`/mnt/memory` is the directory that workers need for agent memory on a self-hosted Claude Managed Agents server. A worker is the process that serves an environment and runs an agent's built-in tools, such as `bash`. If you run your own workers and want memory kept across sessions, give them this directory and make it writable. The arrangement matches the one for memory stores in self-hosted sandboxes.